Callum keeps a small Alpine Linux machine for hobby projects and wants Claude Code installed with the same package tool as everything else on it.

Claude Code provides a signed apk repository for Alpine Linux. These commands fetch the signing key, add the `stable` channel, and install the package together with `bash`:

```sh
wget -O /etc/apk/keys/claude-code.rsa.pub \
  https://downloads.claude.ai/keys/claude-code.rsa.pub
echo "https://downloads.claude.ai/claude-code/apk/stable" >> /etc/apk/repositories
apk add bash claude-code
```

The key should be verified before it is trusted. For apk, Callum does this by computing the downloaded file's checksum:

```sh
sha256sum /etc/apk/keys/claude-code.rsa.pub
```

The result should be `395759c1f7449ef4cdef305a42e820f3c766d6090d142634ebdb049f113168b6`. The `stable` channel gives him a version that is typically about one week old and skips releases with major regressions. Since apk installations do not auto-update through Claude Code, he upgrades with `apk update && apk upgrade claude-code`.